**Q: Are the MCP Apps helpers part of `@modelcontextprotocol/sdk`? Which path do I import them from?**

They live in a separate package, the MCP Apps SDK. Install it with `npm install @modelcontextprotocol/ext-apps@^1`, the 1.x line that pairs with the 1.x MCP SDK. The server helpers come from its `/server` path, and the core JavaScript server pieces still come from `@modelcontextprotocol/sdk`:

```js
import { McpServer } from '@modelcontextprotocol/sdk/server/mcp.js';
import { StreamableHTTPServerTransport } from '@modelcontextprotocol/sdk/server/streamableHttp.js';
import { createMcpExpressApp } from '@modelcontextprotocol/sdk/server/express.js';
import { registerAppTool, registerAppResource, RESOURCE_MIME_TYPE } from '@modelcontextprotocol/ext-apps/server';
```

`registerAppTool` and `registerAppResource` wrap the MCP SDK's own `registerTool` and `registerResource` and fill in the UI metadata for you. `RESOURCE_MIME_TYPE` is the MIME type that an MCP App resource must have, `text/html;profile=mcp-app`. Together they let the server offer interactive UI that renders inside a Claude conversation.